`session.status_running`, when it follows `session.status_idle`, marks the retry point for Model Context Protocol (MCP) connections in Claude Managed Agents (beta). After an MCP server proves unreachable or authentication with it fails, the session emits a `session.error` event and remains usable. The connection to that server is retried the next time the session makes this idle-to-running transition.